Ingrid runs sales operations and is watching a developer demonstrate a trial copy of Zoom's example customer-records app. One screen shows entries she does not recognize, and she asks whether everything on display comes from the company's own phone account.

It may not. The Zoom plugin, a partner-built Claude plugin, reviewed Zoom's CRM-Sample in a reference file in its phone skill. The review found that some screens contained hardcoded demo records, meaning entries written directly into the code, alongside live API calls. A record on screen is therefore not proof that the Zoom Phone APIs returned it.

The review says "some screens" without naming them, so the developer has to check each screen's code to tell demo records from live data. The plugin lists this finding among the contradictions and drift issues in the sample.